**One worker at a time, one model for all roles**

Progress lines like `[1/3] Processing: technical-specifications...` and `[2/3] Processing: lifestyle-emotional...` appear in order in the Claude Cookbook orchestrator-workers example because each worker call finishes before the next begins. The planning call and the worker calls also share a single model setting, `claude-sonnet-5-5` unless another is passed to the constructor.

```python
orchestrator_response = llm_call(orchestrator_input, model=self.model)
# ...later, inside the for loop over tasks:
worker_response = llm_call(worker_input, model=self.model)
```

Both behaviors come from the Python method `FlexibleOrchestrator.process()`, which iterates over the tasks in an ordinary `for` loop.